**Whose tools and credentials do a workflow's agents use?**

The tools, credentials and permission policies of a session's agent carry over to other agents in one case in self-hosted Claude Managed Agents. That case is dynamic workflows (beta), where an agent writes a script that starts many agents for a large task. If the script defines an agent, that agent gets the same three things as the session's agent. The started agents also stay within the session, running as threads of it.